An `if` test in a moving company's quote-drafting script never matches, although the logged value looks right at a glance. A closer look shows `"end_turn"` with literal quotation marks stored in the shell variable, and the developer has started trimming them by hand. The trimming can go. When `jq` reads fields from a Claude API response, its `-r` flag strips the surrounding JSON quotes from string values. For a non-streaming Claude Messages API reply from `claude-opus-5-6`, captured with `curl -s` into `$response`:

```bash
stop_reason=$(echo "$response" | jq -r '.stop_reason')

if [ "$stop_reason" = "end_turn" ]; then
  echo "$response" | jq -r '.content[] | select(.type == "text") | .text'
fi
```

Here `stop_reason`, the field that tells why the reply ended, holds the bare value. The second `jq -r` prints the drafted quote's text blocks without enclosing quotes as well.